**Q: I'm new to this, so sorry if it's obvious. Claude in Word told me "Something went wrong with your request." Is the add-in itself broken? My company runs it through its own cloud provider instead of Claude accounts.**

The message points to the service behind the add-in. In the Claude for M365 add-ins on a third-party platform, this wording, or a 400 error, means that your organization's LLM gateway (the service that forwards requests to the model provider) or the cloud provider rejected the request. Select Copy error details, or the copy icon, beside the error, and the text under `Raw error` shows the rejection in the gateway's or provider's own words. The gateway or provider logs hold more detail than that, so pass the message to your IT team.